**Forum answer: "I upgraded to a stronger Claude model mid-chat and the earlier reasoning wasn't used"**

This is expected for some pairs of models. With preserved thinking, the Claude feature that decides which resent thinking blocks are usable, a model reads blocks from only some other models. Capability doesn't settle the matter, so a move upward can still drop the reasoning. Look up your exact from-and-to pair ahead of time, and check the direction as well. Blocks written by Claude Opus 5.5 are readable by Claude Fable 5.1, while blocks written by Claude Fable 5.1 are not readable by Claude Opus 5.5.

You weren't charged for the blocks that were skipped. On models with preserved thinking, blocks the model can use stay in context and are billed as input, and blocks dropped because the model can't use them are not billed.

You also mentioned a teammate who got a 400 on a switch. An unreadable block wouldn't explain that, as it never triggers an error. There are two candidates:

1. The request carried a thinking type that the new model doesn't accept.
2. The system prompt, the tools or an earlier message changed along with the model, so the request failed the prefix check on a model with preserved thinking.

For the second, keep those three things identical across the switch. The one exception is a destination model that doesn't accept system messages, which needs separate handling. Plan for that case even if you never pick such a model yourself, since any switch can land on one, including a switch made for you by a router or a fallback.